A developer at a houseplant-care app has finished setting up the new Google Cloud subscription for Claude and is now looking at the Python line that builds the client. It passes a project and a region, and she is searching for where those values belong in the new version.

They don't go in the constructor. When code moves from Claude Models on Google Cloud (Google managed) to Claude Models on Google Cloud (Anthropic managed), the Claude API run by Anthropic and reached through a Google Cloud project, the class `AnthropicVertex` gives way to `AnthropicGoogleCloud`:

```python
from anthropic import AnthropicGoogleCloud

client = AnthropicGoogleCloud()
```

The parentheses stay empty because this client reads the project and the workspace ID from environment variables. She sets those variables before the app starts, and installs the SDK package that provides the new client.